**"Sign-in is blocked by this device’s configuration"**

When Claude Desktop on a managed computer shows "Sign-in is blocked by this device’s configuration", no one can use the app on that machine, including members of the organization that manages it. This happens when the Claude Desktop policy, the settings installed by a device management tool, holds a value that Claude Desktop can't read as an organization ID. The key to inspect and correct is `forceLoginOrgUUID`, and its value deserves a check before every deployment.